`anthropic.BetaManagedAgentsAgentParams` identifies one exact version of an agent when a Claude Managed Agents session is created in Go. It holds `ID`, a plain string, and `Version`, wrapped with `anthropic.Int`. A pointer to it fills the `OfBetaManagedAgentsAgent` field of the session's `Agent` union. Go SDK 2.16.0 and earlier spell that field `OfBetaManagedAgentsAgents`, with a trailing s.

```go
session, err := client.Beta.Sessions.New(ctx, anthropic.BetaSessionNewParams{
    Agent: anthropic.BetaSessionNewParamsAgentUnion{
        OfBetaManagedAgentsAgent: &anthropic.BetaManagedAgentsAgentParams{
            ID:      agent.ID,
            Version: anthropic.Int(agent.Version),
        },
    },
    EnvironmentID: environment.ID,
})
```